**Q: Is there a worked example from Anthropic of enforcing a written content policy with Claude? I need decisions that I can audit later.**

Yes. The Claude Cookbook guide "Content policy enforcement with Claude", published August 13, 2026, builds that kind of moderation pipeline. Claude compiles your prose policy into deterministic JSON rules. Claude also extracts typed fields from each piece of content, covering both text and images such as ad creatives. A rule engine then applies the rules to those fields and returns a verdict with an audit trail, and that engine never calls a model. The guide runs the pipeline over three domains and measures it against labeled samples. Its policies and brands are synthetic, so reuse the pattern and supply your own rules.